The integration tests passed in Diego's own terminal but could not reach the staging database when Claude Code ran them. He had already added the database host to his allowed domains, so the failure looked like a bug.

It follows from how Bash sandboxing, the Claude Code feature that limits Claude's shell commands, handles the network. By default, the operating system blocks a sandboxed command's direct connections, and the command has to connect through a sandbox network proxy on the computer, which checks each host against allowed and denied domains. Most database drivers ignore the proxy's environment variables, such as `HTTPS_PROXY`, so they fail to connect, even to hosts that are allowed.

Allowing the host again will not help Diego. The Troubleshoot Bash sandboxing guide for Claude Code shows how to run such programs.